A failed write to a customer-owned bucket in Enterprise Frontier Safeguards (EFS, in beta) is retried by Anthropic, and two clocks run from the time of the request. Within about 46 hours, the bucket has to be restored with each workspace still on it, or the data can be lost. By about 72 hours, retries end and Anthropic deletes the data. It isn't redirected to Anthropic-managed storage, and no one is able to recover it.